When the Claude Console shows **Failed last check** for an Amazon S3 bucket in the Enterprise Frontier Safeguards beta, the Admin API counterpart is a `status.type` of `available` or `active` with a `false` check result. The `status` object of customer-owned storage reports that result, and the time the latest check ran, for those two types and for `draining`. The pass-or-fail result is in `healthy`, and the time is in `last_checked_at`.